**I've built with parallel tool use before. Claude's computer toolset just returned three tool calls in one response. Can I reuse my concurrent executor?**

No, run these one after another. What you received is a batch action: with `computer_toolset_20260801`, Claude can plan a short series of desktop steps, say a click, some typing and then a screenshot, and return them as several `tool_use` blocks in a single response.

The response has the same shape as parallel tool use, which is why it looks familiar. The single difference is execution: a batch is meant to run in order, whereas parallel calls run concurrently. A batch of `left_click`, `type` and `screenshot` only makes sense in that sequence, since the typing goes into the element that the click focused.